The Compliance API is the right Anthropic API for governance and auditing use cases, which involve individual user actions, raw activity events, and conversation content. For such work it is chosen over the Claude Code Analytics API and the Claude Enterprise Analytics API. A separate option, the Analytics dashboard in claude.ai (https://claude.ai/analytics/activity), displays engagement and adoption data in the product for people who do not want to retrieve it programmatically.